**Q: `ant auth status` shows several rows. Which ones count, and can I wire its exit code into a monitoring check for our Claude API access?**

Look at the rows tagged `(active)`. They show the credential source and the workspace that won:

```text
Credentials
  (active) * Profile (user_oauth) [via active_config]       sk-ant-oat01-EXA...
...

Workspace
  (active) * Workspace                                      wrkspc_01... (Engineering)
```

Here the CLI picked an OAuth sign-in stored in a profile, along with the Engineering workspace.

Keep it out of your monitoring check, though. The command describes what the `ant` CLI selected and doesn't perform a health check, so a script shouldn't make decisions based on its exit status.